An old fee-calculation program at a brokerage still runs every month, but the people who wrote it have left, and nobody can say exactly which rules it applies. The operations lead wants to replace it and does not know where to begin. Anthropic's guide "The AI investment firm" says legacy modernization starts with Claude mapping the legacy system and pulling out the business rules buried in its code. The guide's reason is that agents work best on systems they can read. In the guide, mapping and rule extraction come first, before the firm decides how to change the system. For the operations lead, the opening step is to have Claude map the fee program and extract its rules, and only afterward choose a path forward.